**Q: I thought the MCP SDKs were just for writing servers. I need my Kotlin app to connect to a server somebody else wrote in Python. Possible?**

Yes. Every official Model Context Protocol (MCP) SDK also supports building MCP clients, meaning applications that connect to MCP servers, and those clients can connect to any MCP server. Your Kotlin app can use the official Kotlin SDK as a client without matching the server's language. One thing to verify is protocol revisions: the SDKs adopt new ones on their own schedules, so look up what each SDK supports in its documentation. The Kotlin SDK's site is kotlin.sdk.modelcontextprotocol.io, and its repository is modelcontextprotocol/kotlin-sdk.